**Checking turn order and trace parentage in a pipeline**

Priyanka's build service launches `claude -p` and passes along its own trace context. She wants proof that Claude Code's work attached to the service's trace, and she is also puzzled that turn numbers don't line up with sessions.

The `claude_code.interaction` span, the root record of a turn in Claude Code tracing (beta), answers both questions. Its `parent.source` attribute is `env` when the span parented under an inbound `TRACEPARENT`, the environment variable that carries W3C trace context. It is `none` when the span started its own trace. Claude Code reads inbound `TRACEPARENT` in Agent SDK and `-p` sessions, while interactive sessions ignore it.

The turn number is `interaction.sequence`, a counter that starts at 1. Claude Code counts it per process rather than per session, so Priyanka shouldn't read it as a position within a session.